**Q: I'm calling Claude Models on Google Cloud (Anthropic managed) over plain HTTP. Since it's the Claude API, I send `x-api-key` as usual, plus a workspace header, right?**

Send neither. This platform has no API keys, and a raw request authenticates with a Google access token:

```
Authorization: Bearer <Google access token>
```

Leave out `x-api-key`, and leave out `anthropic-workspace-id` too, because the Anthropic workspace ID is already part of the URL.

You're right about much of the rest. Anthropic operates this service, so request bodies, streaming, responses, and the `anthropic-version` and `anthropic-beta` headers match the Claude API. The URL differs, so copy it from the platform's docs page.